Usage data, metrics and behavioral analysis are covered by the product analytics category of connections in Anthropic's product-management plugin. The plugin, primarily designed for the Cowork desktop application and also usable in Claude Code, reaches outside tools by means of MCP connections. Two tools are included under product analytics: one is Amplitude and the other is Pendo.